Event planners at a conference company often ask Claude in claude.ai for a seating spreadsheet or a sponsor deck. A developer collecting those outputs searches the reply text for filenames and misses many of them.

Guessing from text is unnecessary. The Compliance API's Get chat messages endpoint gives each message a `generated_files` array, which lists the files the assistant created through tool use during the conversation, such as PDFs, spreadsheets or slide decks. An entry looks like this:

```json
{
  "id": "claude_gen_file_01TbR8wAcCeFhJkLnPqStUvX",
  "filename": "requirements_summary.csv",
  "mime_type": "text/csv",
  "size_bytes": 2048,
  "md5": "89968669461d95416549937168269d6b"
}
```

The array can be `null`. It is separate from `files`, where the user's attachments are listed, and from `artifacts`, which holds versioned documents. Files that Claude gave the user from a session in the cloud can also show up under an assistant message's `files`.

Access needs Claude Enterprise and a Compliance Access Key with `read:compliance_user_data`.